A developer who implements the Zoom Realtime Media Streams (RTMS) WebSocket protocol by hand, instead of using the SDK, works with a different set of environment variables from the SDK's `ZM_RTMS_` names. Webhook validation relies on a webhook token stored in `ZOOM_SECRET_TOKEN`. The client ID and client secret are stored in `ZOOM_CLIENT_ID` and `ZOOM_CLIENT_SECRET`. All three are named in the Zoom plugin's `zoom-rtms` skill (anthropics/knowledge-work-plugins).

```bash
ZOOM_SECRET_TOKEN=your_webhook_token
ZOOM_CLIENT_ID=your_client_id
ZOOM_CLIENT_SECRET=your_client_secret
```